# Why a changed shell variable does not reach the mcpdo daemon

Changing `MCP_INSPECTOR_SECRET_KEY` in your shell has no effect on an mcpdo daemon that is already running in MCP Inspector v2. The daemon inherited its variables, `MCP_INSPECTOR_DAEMON_TOKEN` among them, from the command that launched it and holds them until it exits. A stdio server launched by the daemon does not get that full set. It sees its `env:` values and an allowlist, which on macOS and Linux is `HOME`, `LOGNAME`, `PATH`, `SHELL`, `TERM` and `USER`, captured from the shell where `mcpdo connect` ran. The process keeping the older values is `mcpdod`.